**Q: I typed my struct with a top-level `requests_per_minute` field on each rate limit entry, and it never gets populated. Wrong shape?**

Yes. The Claude Rate Limits API puts the numbers in a `limits` list on each rate limit group, as `{type, value}` pairs. `type` names the limiter and `value` is the configured limit:

```json
"limits": [
  { "type": "requests_per_minute", "value": 4000 },
  { "type": "input_tokens_per_minute", "value": 10000000 },
  { "type": "output_tokens_per_minute", "value": 800000 }
]
```

Those values are from a sample response, so read your own from the API. Loop over the list and switch on `type`. Other limiter names exist too: a `batch` group can carry `enqueued_batch_requests`.